While building a Go linting service, a developer sees some of the agent's requests to Go's own sites succeed and others fail. She added `goproxy.io` and `go.dev` to the permitted hosts by name, expecting everything to pass, and certain requests are still not accepted.

Claude Managed Agents (beta) treats these hosts differently. In a cloud environment with `limited` networking, an entry in `allowed_hosts` normally lets the sandbox send any request to that host. Go's module services and sites, such as `proxy.golang.org`, `goproxy.io` and `go.dev`, accept only some `GET` and `HEAD` requests, and adding them to `allowed_hosts` does not lift that restriction.

She should design the agent's work so that it depends on no other request method against those hosts, and expect that even some `GET` and `HEAD` requests will not be accepted.